**Q: I was told that if I give Claude a JSON schema, the reply always parses. So I can skip the error handling, right?**

Keep the error handling. Structured outputs in the Claude API, set through `output_config.format`, give you valid, parseable JSON when the response finishes normally, and some responses end another way. The `stop_reason` field says why generation stopped, and two of its values matter here:

- With `stop_reason: "refusal"`, Claude declined for safety reasons, and the output may not match your schema.
- With `stop_reason: "max_tokens"`, the response hit its token limit, and the output may be incomplete.

For the second case the fix is to increase `max_tokens`. Look at `stop_reason` before handing the text to your parser, and handle both values separately from a normal finish.